**Project fields returned by List projects**

Each object in the `data` array of the Compliance API's `GET /v1/compliance/apps/projects` response describes one project. Its fields are `id`, `name`, `created_at`, `updated_at`, `deleted_at`, `href`, `is_coordinated`, `is_private`, `organization_uuid` and `user`. The `href` value is a URL for viewing the project in claude.ai, or null. One further field, `organization_id`, holds the organization's tagged ID and is deprecated.